A Model Context Protocol (MCP) server written out as a JSON string could be added to Claude Code directly on the command line as of April 2, 2025. This option came in Claude Code 0.2.36, alongside a command for importing servers from Claude Desktop. The command that took the JSON string was `claude mcp add-json <n> <json>`.